Elicitation is how a Model Context Protocol (MCP) server can ask the user for confirmation itself. In a multi-server travel workflow, the Travel Server's `bookVacation` tool books the flights and hotel, and the server uses elicitation to have the user confirm the booking. The AI application also plays a part: as the model moves on to booking and the steps that follow, the application requests approval from the user where necessary.